A school district's curriculum tool checks a full set of lesson plans, about 350k tokens, against teaching standards in one prompt. In mid-March 2026 it could run on Claude Sonnet 4.5 or Claude Sonnet 4.6, and the developer wanted to know which needed special handling for input that large.

The answer turned on the 1M token context window, the extended amount of material a model can take in for one request. As of March 13, 2026, its status depended on the model. On Claude Opus 4.6 and Claude Sonnet 4.6 it was out of beta at standard pricing, and requests over 200k tokens worked automatically with no beta header. On Claude Sonnet 4.5 and Claude Sonnet 4 it was still in beta. Choosing Claude Sonnet 4.6 let him send the lesson plans as an ordinary request. The beta for the two older models was later retired, on April 30, 2026.